**`vault_ids` at create time and at update time**

The `vault_ids` field behaves differently in the two session operations of Claude Managed Agents (beta). At session create, it can be set, and it attaches vaults, the stores that hold credentials. At session update, it cannot be set. The SDK docstring for the update case reads: "Not yet supported; requests setting this field are rejected". Include every vault that the session needs in the request that creates it.